`blockReadsOutsideWorkingDirectories` (Claude Desktop 1.46388.1+, Claude Code v2.1.257+) relies on approvals for shell commands when no sandbox is running in a Claude Desktop Code session. A command needs approval if Claude Code recognizes that it reads outside the working directories (the session's folder plus allowed roots) or can't analyze its command line. Claude Code has no view of what a running script or program reads. This command can therefore read outside those directories without a prompt when the permission mode or permission rules allow it:

```bash
python3 report.py
```